**My polling job only looks at Claude Platform user profiles whose `updated_at` moved. That should catch new bans, shouldn't it?**

It can miss them. Changes to `enforcement_status` (the one-value summary of open restrictions and bans) and `enforcement_actions` (the list of those open actions) don't reliably update a user profile's `updated_at`.

Compare the enforcement fields themselves. List your user profiles at regular intervals with `enforcement_status[]=restricted` and `enforcement_status[]=banned`, and check both fields against the values you saw last time. A profile that drops out of that list either shows no open action or was deleted. Anthropic doesn't send webhook events for these changes.